No external API calls, no package installs at runtime, and a fresh environment unless an existing container ID is specified: these are the conditions to design for when writing a custom Skill for the Claude API. A currency-conversion script, for example, cannot fetch live rates, and any library it imports has to be among the pre-installed packages. All three limits come from the code execution container, the isolated environment in which Agent Skills run.